**Decision Guide: Choosing a Training Activity for Claude Cowork**

Claude Academy offers four activities for training a team on Claude Cowork: establishing a champion program, designing an enablement program, sharing Anthropic courses, and exploring AI Fluency behaviors. The first two are programs that the organization builds, and they answer different needs.

| Your need | Activity |
|---|---|
| Adoption that is driven from inside each team | Establish a champion program |
| An ordered learning plan for each group of users | Design an enablement program |
| Courses to pass along to staff | Share Anthropic courses |
| A framework to study | Explore AI Fluency behaviors |

**Choose a champion program when the need is people.** The program recruits department champions and equips them, and those champions promote Cowork adoption within their own teams.

**Choose an enablement program when the need is order.** This program sequences three things, namely training, office hours, and self-serve resources, and it does so for each cohort, meaning each group of users.

**Read a customer guide when you want an example first.** Four guides describe other organizations' experience:

- Jamf reached 89% active usage in eight weeks with Claude Enterprise in AWS Marketplace.
- A $2 billion venture fund made Claude Cowork its shared firm infrastructure.
- Zapier's marketing and engineering teams use Claude Cowork to delegate real work.
- HubSpot product and marketing leaders discuss scaling Claude Cowork.

A marketing department's champion could start with the Zapier and HubSpot guides, since marketing figures in both.